**"Daily limit reached" on a custom Claude for Android widget**

"Daily limit reached" appears on a custom Claude for Android widget after it has asked Claude 30 times in a day. The cap applies to each widget on each device. Every answer a widget gets from Claude counts toward the plan's usage limits, and so does making or changing a widget. Custom home screen widgets are in beta on the Pro, Max, and Ultra plans.